# When Claude Desktop checks `releases.claude.com` for updates

Update checks go to `releases.claude.com` on devices that meet two conditions: the `bootstrapUrl` is on `config.claude.com`, and `bootstrapEnabled` has not been turned off. Claude Desktop v3.6556.1 (2026-10-22) made this automatic for such devices, so the managed key that used to control it no longer matters there. Devices on older releases reach that host only if an administrator has switched on the key, `updateViaUpdatesHost`.